To check your app on one particular simulated device, tell Claude which one. Writing "run it on the iPhone SE simulator" in a Claude Code Desktop session on macOS makes Claude target the iPhone SE simulator for both the build and the launch. The device where the app really started is the one you see in the iOS Simulator pane, the public beta view beside your conversation.